Every call from Claude Enterprise to a ticketing startup's seat map service is failing, shortly after a connect token for its MCP tunnel leaked. The Owner compares **Certificates** on the tunnel's page with the engineer's list and checks each token. Nothing is unknown, but the startup's own certificate authority (CA) has been revoked.

The comparison follows the first case that applies. An unknown certificate or token comes first and leads to the compromise response. Since there is none, the second case holds: your CA was revoked, and calls fail until the CA is replaced.

Order matters for the fix. Because a connect token leaked, new connect tokens are deployed first. The Owner creates one under **Connect tokens** for each cluster or host that used the leaked token, and the engineer deploys them. Then the Owner asks the engineer to follow the procedure titled "If the CA was revoked."